Three engineers start on Monday, and their manager, Arjun, usually emails a getting-started document as an attachment. He would prefer one link that new hires can open in the tool they code with.

Claude Code covers this with the `/team-onboarding` command and the built-in `ShareOnboardingGuide` tool. After the guide is written, the command calls the tool, which uploads `ONBOARDING.md` and returns a share link that teammates can open in Claude Code. Arjun starts with:

```
/team-onboarding
```

He then passes the returned link to the new hires. `ShareOnboardingGuide` is available to claude.ai subscribers on Team and Enterprise plans. A permission rule that matches all uses of it is just the name, written without parentheses.